Accurate token counts for Claude come from the Claude API itself, which has an endpoint built for the job. Suppose a team wants the exact size of a long instruction file before sending it to `claude-opus-5-6`. They send the text as a user message, together with that model ID, and read the number that comes back in `input_tokens`. The endpoint that performs this count is `count_tokens`, at `POST /v1/messages/count_tokens`. Tokenizers such as OpenAI's `tiktoken` cannot stand in for it, since their estimates are wrong for Claude.